**Is excluding the bucket from cleanup enough?**

*Our test account has a job that sweeps resources. I had the S3 bucket added to its exception list, so we're fine for EFS, right?*

Not yet, because the bucket is one of three things to protect. Enterprise Frontier Safeguards (EFS, beta) customer-owned storage depends on the Amazon S3 bucket, its encryption key, and the roles that give Anthropic access. If something deletes any one of them, the bucket stops working. Cleanup jobs are a known hazard in some test accounts, and the prerequisite is that no automation deletes the bucket, the key, or the roles. Ask the team that manages the cloud account to confirm this for all three before you put a workspace's Sealed Safety Data there.